**How to learn an unfamiliar codebase with Claude Code's output styles**

An output style sets Claude's role, tone and response format for a Claude Code session. Two built-in styles, Explanatory and Learning, are aimed at understanding the code as it changes.

1. **Select Explanatory.** In the terminal, run `/config` and choose **Output style**. Explanatory fits when you're getting to know a codebase or want the reasoning delivered with the change.

2. **Assign tasks as usual.** Claude carries them out as it does in the Default style and adds short explanations of why it chose what it chose.

3. **Read the `Insight` blocks.** Each explanation appears in the conversation, before or after the code it concerns, and makes two or three points about your codebase or about the code Claude wrote. After Claude adds an API endpoint, one might read:

```text
★ Insight ─────────────────────────────────────
- Every route in this repo goes through the withAuth wrapper, so the new endpoint gets session checks without its own middleware.
- Rate limits are set per route in limits.ts, which is why this change adds an entry there rather than a global default.
─────────────────────────────────────────────────
```

4. **Switch to Learning for practice.** In the Learning style, Claude still explains its choices, and it also leaves small pieces of code for you to write. You get hands-on coding while the task still gets finished.

5. **Record project knowledge in CLAUDE.md.** If you want Claude to know a convention you've picked up, such as rate limits being set per route, write it in CLAUDE.md. An output style isn't the place for facts about the project.